A new engineer inherits a ski resort's guest-messaging backend. The only record of what instruction packages were uploaded for Claude is a hand-kept spreadsheet, last edited two winters ago.

The Skills API can report the real inventory. Those packages are Agent Skills, folders of instructions, scripts and resources. In the Python SDK, `client.skills.list()` returns every Skill available to the workspace, covering both Anthropic's pre-built Skills and custom uploads. Each item exposes `id`, `display_name` and `source.type`. The `source` parameter filters by Skill type, and `source="custom"` narrows the result to the custom ones, which is what the spreadsheet was meant to track.

```python
client = anthropic.Anthropic()

# Everything the workspace can use
for skill in client.skills.list():
    print(f"{skill.id}: {skill.display_name} (source: {skill.source.type})")

# Custom uploads only
custom_skills = client.skills.list(source="custom")
```